A graduate student in ecology keeps finding reports online and wants to ask Claude about them, but attaching each file seems expensive in tokens, the units of text that Claude processes. She wonders whether there is a lighter way to get the content into the conversation.

PDF Token Saver, a plugin listed in the Claude marketplace on claude.com, is built for this. Instead of attaching the file, she pastes the link to the PDF and types her question. Claude then reads the text of the PDF. According to the plugin's listing, this takes about half the tokens of an attached PDF on average. The figure is an average and the listing's own claim, so a particular document may save more or less. To start, she uses the "Add to Claude" button on the plugin's page.